An engineer on a game studio's tools team copies his trusted bootstrap commands into the setup script of a Claude Code cloud environment. The network settings allow his package registries, but the script still fails.

Two other common causes deserve a look. First, Claude clones the GitHub repository fresh for every cloud session, so a script that references a file or path that doesn't exist in a fresh clone will fail. A file that lives only on his own machine won't be there. Second, a command that works locally can need a different invocation on Ubuntu.

He reads the script line by line, confirming that each path exists in a newly cloned copy of the repository and that each command is written the way Ubuntu expects. Once it's corrected, he starts a new session, which runs the script again.